**The setup message for a Claude Tag weekly status routine**

The setup message for a Claude Tag weekly status routine is the request, sent once in the team's channel, that tells Claude to post a status digest each week. Three choices go into it: the day the digest appears, the time zone, and the sections the team wants the digest to contain. Claude Tag is Claude added to the channel as @Claude, and a routine is work it repeats on a schedule.